`PROBE_DURATION_MS` and `PROBE_CONNECT_TIMEOUT_MS` are the two timing keys in the probe-sdk skill reference of the partner-built Zoom plugin for Claude. For Zoom's Probe SDK, `PROBE_DURATION_MS` holds the probe duration and `PROBE_CONNECT_TIMEOUT_MS` holds the probe connect timeout, both in milliseconds. Each is an optional `.env` key whose value is chosen by the developer's product policy. For `PROBE_DURATION_MS`, the reference adds that the defaults align with SDK guidance.